`userPluginMarketplacesEnabled`, a Claude Desktop managed configuration key, gained a wider effect through a breaking change in v6.28899.2 (2026-11-19). When the key is off, it now usually also stops plugins kept in skills folders, together with their hooks and servers, and it usually stops `/plugin-authoring` too. Plain skills were not affected by the change and still load.